A logistics company routes dispatcher chats to different Claude models and maintains its own table of how each reacts when returned thinking blocks no longer match the conversation before them. That comparison is the prefix check, and a setting replaces the table.

`prefix_mismatch_behavior` chooses the outcome of a failed check for the request that carries it: `"error"` gives a 400 error, and `"drop_block"` drops the invalid blocks. It needs the beta header `thinking-binding-controls-2026-08-01`, and sending it with thinking off is a 400 error on every model. In the Python SDK:

```python
client = anthropic.Anthropic()
response = client.beta.messages.create(
    model="claude-opus-5-6",
    max_tokens=16000,
    thinking={
        "type": "adaptive",
        "block_binding": {"prefix_mismatch_behavior": "error"},
    },
    messages=[{"role": "user", "content": "Plan today's routes."}],
    betas=["thinking-binding-controls-2026-08-01"],
)
```

The Java and PHP SDKs spell the name `prefixMismatchBehavior`, and the C# and Go SDKs spell it `PrefixMismatchBehavior`.